**How can Anthropic spot misuse spread over lots of requests if it doesn't store our data?**

It uses automated safety monitoring, a second defensive layer on top of the classifiers that screen individual requests. That layer looks for patterns of misuse across many requests. With Enterprise Frontier Safeguards (EFS), announced in public beta on November 23, 2026, Anthropic can provide this monitoring without storing any customer data. The monitoring system analyzes data that is stored entirely on infrastructure the customer controls, so the data it examines sits with the customer rather than with Anthropic.